Sending a message to Claude Opus 4.6 on Amazon Bedrock from Java (Anthropic Java SDK 2.x) takes a Bedrock model ID in the parameters and a client routed to Bedrock. The routing comes from the client's backend, supplied by `BedrockBackend.fromEnv()`.

```java
import com.anthropic.client.AnthropicClient;
import com.anthropic.client.okhttp.AnthropicOkHttpClient;
import com.anthropic.bedrock.backends.BedrockBackend;
import com.anthropic.models.messages.MessageCreateParams;
import com.anthropic.models.messages.Message;

void main() {
    MessageCreateParams params = MessageCreateParams.builder()
        .model("global.anthropic.claude-opus-4-6-v1")
        .maxTokens(1024L)
        .addUserMessage("Name three rivers in Europe.")
        .build();

    AnthropicClient client = AnthropicOkHttpClient.builder()
        .backend(BedrockBackend.fromEnv())
        .build();

    Message response = client.messages().create(params);
}
```

The call `client.messages().create(params)` returns a `Message`.